**Cached prompts and third-party providers change the bill**

Two oversights can distort the dollar estimate for evaluating a Claude app. One is leaving caching out: writing to the cache is charged at 1.25 times the input rate, and reading from it is charged at a model-specific rate. The other is applying first-party Claude API prices to an app served through Bedrock, Vertex or some other provider, where the provider's own rate card governs. A sound estimate starts from the correct price list, then prices base input, base output and both cache counts, covering every `usage` field.